**Q: I've drafted policies for years and assumed more precision is always better. Shouldn't the language that ai-governance-legal's policy-monitor suggests name the exact AI models we use?**

The policy-monitor skill in Anthropic's AI Governance plugin (ai-governance-legal) takes the opposite view. It holds that AI policy language is unusually prone to becoming outdated, because the field moves fast and vague language ages better than specific commitments.

Its drafting standards therefore prefer durable wording. The suggested text should say "AI-assisted" instead of naming specific models, since those will change. It should say "automated or AI-assisted decisions" instead of giving technical descriptions. The skill still has Claude match the voice and style of your existing policy and name the section where the language belongs.